The ZDR eligibility list is what a company building on Claude Platform can use to check which of its own customers ("end customers") may receive zero data retention (ZDR) on the models that the check covers. Anthropic publishes it as a series of versions. Every version is one complete CSV file with its own ID, and that ID begins with `elst_`. Under the company's Agreement with Anthropic, the list is confidential. Checking eligibility is its only permitted use, and it may be shared only with people inside the organization who need to see it for that work.